# Code review: formatting organization setting changes in Python

A pull request adds a helper that turns one entry of the `updates` array into a line of text. The array belongs to a `ClaudeOrganizationSettingsUpdated` activity returned by the Compliance API's `GET /v1/compliance/activities`.

```python
def describe(update):
    state = "on" if update["current_value"] else "off"
    return f'{update["type"]} turned {state}'
```

**Review comments**

The helper treats every setting as a switch. That fits a true or false value in `"claude_ai_skill_creation_enabled"` (Claude.ai skill creation), `"managed_agents_enabled"` (the `ManagedAgentsEnabled` update), `"lti_course_projects_enabled"` (LTI course projects) and `"inline_visualizations_enabled"` (inline visualizations). Even for these, the values are optional and nullable, so direct indexing can raise a `KeyError`, and a null would be printed as "off".

The skill publish policy breaks the logic outright. An update of type `"claude_ai_skill_publish_policy"` holds `"off"`, `"open"`, `"review"`, `"unspecified"` or null. The string `"off"` is truthy in Python, so a policy changed to `"off"` would be reported as turned on.

Maps are mishandled too. `"organization_banner_settings"` and `"claude_in_slack_settings"` carry `map[unknown]` or null, and reducing a map to on or off throws away its contents.

**Suggested revision**

```python
import json

def show(value):
    if isinstance(value, bool):
        return "on" if value else "off"
    if isinstance(value, dict):
        return json.dumps(value, sort_keys=True)
    return "null" if value is None else str(value)

def describe(update):
    before = show(update.get("previous_value"))
    after = show(update.get("current_value"))
    return f'{update.get("type")}: {before} -> {after}'
```

This version prints policy strings unchanged, serializes maps whole, and keeps null distinct from false.